Ingrid administers software for a logistics company and is cataloguing what each connected tool offers. For the finance platform her colleagues want to use with Claude, she has noted the bill, card and expense tools and wants to know what else is listed.

The platform is Light, which handles company spend, bills, cards and accounting. The tool list for the Light connector in the Claude marketplace also includes these six entries:

- `attach_files`
- `list_documents`
- `read_documents`
- `create_support_ticket`
- `get_batch_operation_status`
- `google_search`

Three further tools have skills in their names: `load_skill`, `delete_user_skill` and `delete_system_skill`. The listing gives these tools by name. Ingrid can record the nine names in her catalogue, together with the listing's statement that the connector is scoped to each user's account and permissions.